**Test plan: checking an Okta federation setup one hop at a time**

This plan covers a workload that reaches the Claude API through Workload Identity Federation (WIF), in which an Okta-issued JWT is exchanged for an Anthropic access token. Testing each hop separately shows whether a failure belongs to Okta or to the exchange.

**Stage 1: Okta issues a token.** Send a POST to the issuer URL followed by `/v1/token`, with four form fields:

| Field | Value |
|---|---|
| `grant_type` | `client_credentials` |
| `scope` | a granted scope, for example `anthropic.access` |
| `client_assertion_type` | `urn:ietf:params:oauth:client-assertion-type:jwt-bearer` |
| `client_assertion` | an RFC 7523 JWT signed with the Okta app's private key |

*Pass:* the JSON response holds an `access_token`, which is the identity token for stage 2.

**Stage 2: Anthropic accepts the token.** *Pass:* the exchange returns an `access_token` whose prefix is `sk-ant-oat01-`, along with `expires_in` in seconds. *Fail:* HTTP `401` with type `authentication_error` and message `Authentication failed`. That response is opaque, so read the deny reason on the authentication history page of the Claude Console at `https://platform.claude.com/keys/workload-identity?tab=history`. Suspect an `issuer_url` mismatch first, since it is the most common cause on the Okta side.

**Stage 3: authentication survives a long session.** This stage applies to shells that run the `ant` CLI. For every exchange, `ant` rereads the file that `ANTHROPIC_IDENTITY_TOKEN_FILE` names, so a long-running shell needs a timer that writes a new Okta token into that file. *Pass:* the timer keeps rewriting the file, and later `ant` commands still authenticate.